The clinical-trial-forecast report style guide, from Anthropic's life-sciences repository, bans machine shorthand in prose. That covers tags such as `[derived: …]`, `[estimate]` and `[reported: …]`, arrows or slashes doing the work of words, and self-audit lines like "Verified: …". Provenance is written out in words, for example "our estimate" or "reported in the trial's primary paper". Checks for misread numbers or claims belong to the verification pass, where anything found wrong is fixed or dropped and never annotated.